**Briefing: measurement and review features of the Adspirer Advertising Agent plugin**

*Subject.* Adspirer Advertising Agent is a Claude marketplace plugin for running ad campaigns from Claude. This briefing covers what its listing claims about measuring results and reviewing an advertising account.

*Metrics.* The listing says that the plugin tracks five metrics. Their usual meanings are given below.

| Metric | Full name | What it expresses |
|---|---|---|
| ROAS | Return on ad spend | Revenue relative to the money spent on ads |
| ACoS | Advertising cost of sales | Ad spend as a share of the sales attributed to ads |
| CPA | Cost per acquisition | Spend for each conversion gained |
| CTR | Click-through rate | The share of ad impressions that lead to a click |
| Cost per lead | Cost per lead | Spend for each lead gained |

*Review tasks.* Two of the listed abilities examine an existing setup. The plugin can find wasted spend, and it can audit conversion tracking, which is the recording of the actions an advertiser counts as results.

*Writing.* The listing also says that the plugin can "write on-brand ad copy," meaning ad text that fits the advertiser's brand.

*Other data.* Beyond the ad platforms themselves, the plugin can read Google Analytics 4 and Search Console, according to the listing. The verb used for these two tools is "read," whereas the verb used for the ad platforms is "run."